Picture two self-hosted Claude Managed Agents servers on PostgreSQL (`store.backend: postgres`). A client streams a session from server A while server B records an event for that session. Server A picks the event up when it next queries the database for new events in the sessions being streamed, so the wait is roughly one polling interval at worst. That interval is `store.event_poll_interval` (`CMA_STORE__EVENT_POLL_INTERVAL`), which is `25ms` unless you change it.